After spotting a request ID at the top of a Claude prompt, a developer should first ask whether anything depends on it. If nothing does, it can simply be removed. If it must stay and must vary, it belongs after the last `cache_control` breakpoint, where it no longer alters the cached prefix. Content that varies only by accident, like the output of `json.dumps(d)` without `sort_keys=True`, can be made deterministic. These three moves (delete, relocate, stabilize) are the remedies for silent invalidators in Claude API prompt caching.